**Q: I enabled gateway model discovery in Claude Code, expecting every model on our gateway to show up in `/model`. Some are missing. Bug?**

Probably not, because discovery filters the list. With `CLAUDE_CODE_ENABLE_GATEWAY_MODEL_DISCOVERY=1` set, Claude Code requests the model list from your LLM gateway at startup and adds only the IDs that include `claude` or `anthropic`. An ID with neither word is skipped, and you add a model like that as a custom model option.

There is one more exception to check. When a `modelPicker` lineup replaces the picker's built-in options, Claude Code doesn't add the discovered models to the picker, even those whose IDs match. Compare the missing IDs against the two words first, then find out whether a `modelPicker` lineup is in effect.